**A prompt that asks for exact steps, workarounds and escalation**

Troubleshooting tickets call for exact steps that resolve the issue, workarounds for common problems, system requirements where they are relevant, and a closing escalation path if one is needed. A prompt requesting all of these, written in clear numbered steps with technical details, appears in the Claude Cookbook's "Basic workflows" recipe of December 19, 2024. It gives the model the role of a technical support engineer and is stored under the key "technical" in `support_routes`, the Python dictionary of team prompts in the routing example. Like the rest of the recipe, it illustrates a concept and is not production code.